BLAST and cryo-electron tomography serve as contrasting technologies in the Optimization Function Selection skill of Anthropic's bio-research plugin. The skill describes BLAST as widely used but not critical: it appears in countless projects and is rarely the critical tool, but its cumulative impact is enormous. Cryo-electron tomography is described as not widely used but highly critical, being too complicated for broad adoption while generating data that is impossible to get otherwise.